**Strange bug: I added a command entry to our Claude Code MCP allowlist, and a stdio server that was allowed by name stopped loading. What happened?**

That is intended behavior of `allowedMcpServers`. As soon as the allowlist has even one `serverCommand` entry, each stdio server has to match a `serverCommand` entry, and a `serverName` entry alone no longer admits it. Add the exact command and arguments of that server as its own `serverCommand` entry.

Remote servers follow a parallel rule. When the allowlist includes any `serverUrl` entry, a remote server must match one of the `serverUrl` patterns. Keep in mind that entries from every settings file merge into one list unless `allowManagedMcpServersOnly` is set.